Smart reports on Claude Enterprise plans can normally draw on chat, Claude Code and Claude Cowork when analyzing how a team uses Claude. Coverage narrows for an organization that uses zero data retention for Claude Code. In that case the reports still cover chat and Claude Cowork, and Claude Code is left out of them.